**`GET /rest/api/search` and `GET /rest/api/search/user` in Confluence Cloud**

`GET /rest/api/search` is the broad v1 search in Confluence Cloud, covering content, spaces and users at once. Its parameters are `cql` (the Confluence Query Language expression), `limit`, `start`, `includeArchivedSpaces` and `excerpt`, which can be `highlight`, `indexed` or `none`. Results are typed. The API reference in the confluence plugin of Anthropic's claude-tag-plugins repository also lists `GET /rest/api/search/user`, which searches users only and takes `cql`, `limit` and `start`.

```
.results[].content
.results[].space
.results[].user

user.fullname ~ "jane"
```